**Q: When I update a Claude Tag bundle's plugin list, my understanding is that the "available to the organization" rule only applies to plugins I'm adding, and the ones already in the bundle can stay. Have I got that right?**

Yes. The rule belongs to Update Bundle Plugins, an endpoint in Anthropic's beta organization API for Claude Tag:

```
POST /v1/organizations/claude_tag/bundles/{bundle_id}/plugins
```

Every Plugin that the update adds to the Bundle has to be available to the organization. A Plugin that is already in the Bundle can always be kept. This matters because the request's `plugin_ids` field replaces the entire list, so keeping a Plugin means sending its ID again, and an ID that the Bundle already holds is always allowed to remain.